Synthesize is the third and final stage of the fraud-detection skill in Anthropic's Claude for Healthcare plugin, running after Detect and Adjudicate. It produces two things: provider narratives and novel leads that have been adversarially verified. The leads include cross-detector patterns, ownership rings and referral loops. Like every output of the skill, they are indicators for human investigation and not a determination of fraud.